**`max` and `low` at the two ends of `effort`**

`max` and `low` behave very differently when Claude Sonnet 4.6 or Claude Opus 4.6 drives the `computer_20251124` computer use tool (the version that requires a beta header), according to internal benchmarking. `max` should be avoided, since it adds token cost and brings no accuracy improvement on UI tasks. `low` is a strong option for cost-sensitive loops: it uses fewer output tokens than disabling thinking entirely, because the model makes fewer mistakes and so needs fewer retries.